**Zoom Meeting SDK: no transcript access**

The Zoom Meeting SDK provides no access to meeting transcripts. The Zoom plugin for Claude (`anthropics/knowledge-work-plugins`) lists "No transcript access" as a limitation in the AI Companion reference of its meeting-sdk skill, with the note "Use REST API or RTMS for transcripts". The two alternatives differ in timing. RTMS is for real-time transcript access, while the Zoom REST API is for meeting summaries and transcripts after the meeting.